The Legal Data Hunter MCP server, which gives Claude access to a database of legal documents, provides seven tools. Its Claude marketplace listing names them as `search`, `resolve_reference`, `get_document`, `discover_countries`, `discover_sources`, `get_filters` and `report_source_issue`. All seven come from the one server that the plugin supplies.